# Keeping local Claude Code sessions out of sensitive files

Dmitri administers developer laptops at a law-tech firm, and his concern is the agent opening files it has no business reading. Managed settings for local Claude Code sessions handle this at two levels.

As a baseline, admins write Read deny rules for sensitive paths under `permissions.deny`. Claude Code checks deny rules first, and a deny rule in managed settings cannot be overridden by a user or project setting.

The locked configuration goes further and uses two settings together. With `permissions.blockReadsOutsideWorkingDirectories` and `sandbox.filesystem.denyRead`, file-tool reads are restricted to the project and listed paths are blocked. Anthropic's enterprise guide to securing coding agents pairs them for Dmitri's case, where developers should not be able to loosen the rule.